A plumbing contractor rattles off everything he'd like to see each month: job revenue, unpaid invoices, payroll, new leads, deals closed, parts margin, hiring costs and marketing spend. He asks for all of it on a single page.

The report-builder skill in Anthropic's Small Business plugin follows the rule "One report, one purpose." When an owner describes eight unrelated metrics, the skill treats that as probably two reports. It tells Claude to suggest the split rather than build one unreadable pack. For the contractor, that means Claude proposes dividing the list before anything is built. The rule says to suggest, and it says "probably", so it is a recommendation put to the owner. It is one of the rules that the skill applies to report specs, the saved definitions that every report resolves to before data is pulled.